**Q: Domain template in the data-context-extractor skill: what format, and which sections?**

The Domain Reference File Template, part of the data-context-extractor skill in Anthropic's Data Analyst plugin, is Markdown filled with bracketed placeholders such as `[DOMAIN_NAME]` and `[TABLE_1_NAME]`, which you replace with your own details. Its sections run in this order:

```markdown
## Quick Reference
## Key Tables
## Key Metrics
## Sample Queries
## Common Gotchas
## Related Dashboards (if applicable)
```

The last section carries the "if applicable" label, so a domain file includes Related Dashboards only when there are dashboards to list.